**Q: My `claude -p` runs never show up in the `claude --resume` picker, even after `Ctrl+A`. Bug? How do I get the right ID?**

It isn't a bug. Sessions created with `claude -p` (a non-interactive run) or with the Agent SDK don't appear in Claude Code's session picker. You resume them by ID, using the `session_id` your original run printed.

For a non-interactive run, the ID is the `session_id` field of the `--output-format json` output. Pass that value on the command line:

```bash
claude --resume <session-id>
```

If Claude Code answers `No conversation found with session ID: <session-id>`, re-check what you typed against that `session_id` value, since a mistyped ID is a common cause.